**Service accounts in Python: archived, not deleted**

A service account can be archived through the Anthropic Python SDK's beta organization methods, and no method deletes one. Archiving posts to /v1/organizations/service_accounts/{service_account_id}/archive and gives back a `BetaServiceAccount`, the same type that creating, fetching and updating (also a POST) return. Only listing differs, producing `SyncPageCursor[BetaServiceAccount]`. Every request starts from /v1/organizations/service_accounts, and the five methods `create`, `retrieve`, `update`, `list` and `archive` belong to `client.beta.organization.service_accounts`.

```python
accounts = client.beta.organization.service_accounts
archived = accounts.archive(service_account_id)
listing = accounts.list(**params)
```